**Decision Guide: Does Taskrabbit Booking Assistance Fit the Job?**

Taskrabbit Booking Assistance is the name of Taskrabbit's MCP connector on the Claude marketplace. The questions below match common needs against what its listing, at claude.com/marketplace/plugins/taskrabbit, says the connector supports.

**Do you need to know whether a Taskrabbit service is offered where you are?**
Availability checks are among the currently supported capabilities. With the connector, Claude can check service availability in the user's location.

**Do you want a price for your own area?**
Location-based pricing is also currently supported, so Claude can check what a service costs in the user's location.

**Are the details of the job still unclear?**
Scoping conversations are the third capability that the listing names. In a scoping conversation, Claude asks questions to understand what the user needs.

**Is the job a home service?**
The listing states that the supported capabilities run across Taskrabbit's range of home services, and it presents the connector as a way to find and book local Taskrabbit services nearby.

**Which tools come with it?**
There are three, and their identifiers are:

- `check_service_availability`
- `generate_deep_link`
- `list_supported_services`

The listing marks its capability list with the words "currently supported" and "include," so availability checks, location-based pricing and scoping conversations describe the connector's support at the time of the listing.